An identity administrator at an energy firm already manages per-user settings in Entra ID. She would like to hand out the telemetry address and bearer token for the Claude add-ins the same way, instead of maintaining another configuration file.

In a direct-provider deployment of Claude for M365 (the Claude add-ins for Excel, PowerPoint, Word, and Outlook on Bedrock, Vertex AI, Foundry, or a gateway), the custom OpenTelemetry collector keys can be delivered as ID token claims. Two conditions apply: `entra_sso=1` is set, and the add-in signs in through the organization's own Entra app registration.

The address, `otlp_endpoint`, can go in a claim. The token should not. When `otlp_headers` holds a credential, it should be left out of the claims, because other users can likely read extension attributes. She should deliver `otlp_headers` through a bootstrap endpoint, which returns the keys in a JSON body.